While writing a design note for a library's book-acquisition agent, a developer copies a line from an older project: "The agent reasons against a fixed token allowance." The older project ran on a Claude 4.5 model. The new agent runs on Claude Managed Agents with Claude Sonnet 4.6, so the line is wrong.

Managed Agents picks the thinking mode by model generation. On models newer than Claude 4.5, including Claude Sonnet 4.6, it uses adaptive thinking, the recommended alternative to budget-based thinking. Manual thinking, also called extended thinking, has Claude think against a token budget, and Managed Agents turns it on only for Claude 4.5 models, with a fixed budget that developers can't change.

The corrected note should say that the agent uses adaptive thinking and that depth and cost are tuned by setting effort on the agent's model. Managed Agents doesn't let developers set `budget_tokens`.